**More subagents is better, right? I was going to have the Workflow tool from Anthropic's orchestration mode example create one subtask per chunk of each file.**

The example advises against that. `Workflow` is its custom Claude API tool for running subtasks as parallel agents, and the granularity guidance in the tool's description says each subtask should cover a distinct concern, component or question. Slicing by line or by file section is the approach it tells the model to avoid. The number of subtasks should also track the size of the user's request. For a focused review of a module a few hundred lines long, about ten subtasks is rarely exceeded with good reason. A broad audit across a large codebase can warrant a higher count.